**Memo to the cloud storage team: buckets used by EFS**

Our Claude workspaces are moving to Enterprise Frontier Safeguards (EFS), which is in beta. Under EFS, Anthropic writes Sealed Safety Data (encrypted prompts, responses and model reasoning that even we can't read) to buckets we own, and your team will administer them. Please handle these buckets differently from general-purpose storage.

**Which service.** Workspaces on Claude Platform on AWS need Amazon S3. Workspaces on Claude Models on Google Cloud (Anthropic managed) need Google Cloud Storage. Workspaces on Claude Platform, meaning the Claude API set up in the Claude Console, can use either.

**How to provision in AWS.** You can connect several buckets from our existing AWS account. Give every bucket a CloudFormation stack or Terraform folder of its own rather than defining two buckets in one.

**What may be written.** A bucket that receives Safety Cases, the items our reviewers examine, can accept our team's response files. Beyond those files, write nothing: no test objects, no exports, no notes. Existing contents must stay as they are.

**How to decommission.** After a workspace stops using a bucket, the next step is deleting that bucket's storage destination, where that is possible. Where it isn't, don't remove Anthropic's access yet; raise it with our Anthropic account team first. A bucket whose contents are all beyond the retention period gets no exemption from this order.